`meeting-active` is the CSS class that the Zoom plugin's `build-zoom-meeting-sdk-app` skill uses to hide a host web app when a Zoom Meeting SDK Client View meeting starts (Client View is Zoom's full-page UI). The class is added to both the root element and the body inside the `ZoomMtg.init` success callback:

```javascript
// In ZoomMtg.init success callback:
document.documentElement.classList.add('meeting-active');
document.body.classList.add('meeting-active');
```

Two CSS rules then act on it. The first hides the app's own container, `.your-app`, and the second sets the body background to `#000`:

```css
body.meeting-active .your-app { display: none !important; }
body.meeting-active { background: #000 !important; }
```